A Certificate of Confidentiality (CoC) is described in the FDA clinical protocol template that is part of the clinical-trial-protocol skill in Anthropic's anthropics/healthcare repository. According to the template's Section 10.1.3, a CoC may be necessary for some studies. It provides protection to researchers and research institutions from being forced to provide identifying information on study participants to any federal, state or local authority.